**Q: HIPAA is enabled on our Claude Enterprise org, but our Primary Owner hasn't applied the extra configuration for Claude Code and Cowork yet. Both still open fine. Can we use patient data in them for now?**

For Cowork, no. Until the Primary Owner applies the HIPAA configuration, Cowork is available but not covered by your Business Associate Agreement (BAA). For Claude Code, it depends on zero data retention (ZDR). With ZDR enabled, Claude Code is covered, but ZDR is offered only on qualified accounts. Without ZDR, Claude Code is in the same position as Cowork: it works, yet the BAA doesn't cover it. Don't use protected health information with a product that isn't covered, even though it opens normally.